Imagine a long-running, asynchronous Claude Fable 5 agent that has drafted a customer message halfway through a larger job. The user must read that draft exactly as written, yet the agent has more steps to finish before its turn ends. Since the input of a tool call is never summarized, the draft survives unchanged if Claude hands it over as tool input. A developer can exploit this by defining a client-side tool whose input gets displayed to the user, a pattern called a send-to-user tool.